**`SOLARPUNK_THEME_PROMPT`**

`SOLARPUNK_THEME_PROMPT` is the example theme-constraint prompt, meaning system-prompt text that fixes one aesthetic for Claude's frontend output, in the Claude Cookbook guide "Prompting for frontend aesthetics" (October 21, 2025). The Python string is wrapped in `<always_use_solarpunk_theme>` tags and specifies five things: palette, shapes, patterns and textures, atmosphere, and typography.

```python
SOLARPUNK_THEME_PROMPT = """
<always_use_solarpunk_theme>
Always design with Solarpunk aesthetic:
- Warm, optimistic color palettes (greens, golds, earth tones)
- Organic shapes mixed with technical elements
- Nature-inspired patterns and textures
- Bright, hopeful atmosphere
- Retro-futuristic typography
</always_use_solarpunk_theme>
"""
```